Two kinds of request leave a ski-rental shop's support bot, which runs on Claude Haiku 5.5 (`claude-haiku-5-5`). One begins with a 200-token greeting policy. The other begins with a 4,000-token sizing and pricing guide. The developer resends both blocks all day and wants to pay less for the repeated text.

Prompt caching is the feature for this, with one threshold to check: the minimum cacheable prompt length on Claude Haiku 5.5 is 512 tokens. The 4,000-token guide clears it, while the 200-token policy alone is too short to cache.

For prompts up to 100,000 tokens on Claude Haiku 5.5, a cache read costs $0.01 / MTok against $0.10 / MTok for base input, and a 5-minute cache write costs $0.125 / MTok. Cache read prices differ by model, so these figures apply only to Claude Haiku 5.5.